Tom Moor, Head of Engineering at Linear, commented on Linear's MCP integration in Anthropic's June 18, 2025 announcement of remote MCP support for Claude Code. The integration connects Claude Code to Linear's projects and issues through an MCP server. Moor said: "With structured, real-time context from Linear, Claude Code can pull in issue details and project status—engineers can now stay in flow when moving between planning, writing code, and managing issues. Fewer tabs, less copy-paste. Better software, faster."